Nothing failed, yet something is missing. A bike-repair diagnostic assistant on Claude Sonnet 4.6 (`claude-sonnet-4-6`) displays Claude's reasoning in a side panel, and partway through some tool loops the panel goes blank. The Claude API returned a normal response with no error.

The assistant requests extended thinking, the deprecated setting that gives Claude a fixed thinking budget via `budget_tokens` and returns its reasoning in a thinking block. A response with neither a thinking block nor an error points to one cause: the assistant turn in progress didn't begin with a thinking block. When that happens, the API doesn't reject the request; it serves it with thinking off. To restore the reasoning, the developer sends the assistant turn back whole, with its thinking block first. Code that drops the block during a tool loop triggers this, and so does a request ending with a prefill.